Intuit QuickBooks in Claude is a plugin for the Claude product. It handles three kinds of bookkeeping work in QuickBooks: categorizing transactions, reconciling accounts, and managing bills. Anthropic announced the plugin in the Claude changelog, in an entry titled "Intuit QuickBooks in Claude is now available," which lists Claude as the product and Plugins as the feature.